# Questions and answers: finding billing records for Claude paid plans

**Where are the invoices for a Claude Pro, Max, or Ultra plan bought on the web?**
They are in the Invoices section of Settings > Billing. Reach it by clicking your initials or name in the lower left corner and selecting "Settings". Each invoice has a "View" button next to it that opens it.

**Is there a copy outside Claude?**
Yes. All invoices for these web subscriptions are emailed automatically to the billing email address. A search for the subject line "Your receipt from Anthropic" finds the earlier ones.

**I paid for Pro, Max, or Ultra. Why does my account show as free?**
There are two things to check. One is the login: you may be signed in with a different email than the one behind the paid account, so try any alternative addresses. The other is the payment: a payment method that failed leads to a downgrade. Settings > Billing shows your recent payment status and lets you update the payment method or billing details if needed.

**Where do I see my monthly API credits?**
Look in the Claude Console. Monthly API credits come with Max, Ultra, and Team plans, and all credits appear under Settings > Billing in your linked Console organization. Each one is shown with its amount and its expiry date.

**Can API usage end up billed to my Claude plan?**
No. Usage is never charged to your Claude plan.